Nadia leads customer support at a company on Claude's Enterprise plan. She built a project full of reply templates. Her twenty agents should use it without altering anything, while two senior agents need to keep it up to date.

Shared projects in Claude (Team and Enterprise plans) have three permission levels:

- **Can view:** members see project contents, access knowledge and chat, but can't make changes.
- **Can edit:** members can modify instructions, update knowledge, manage other members and actively contribute.
- **Owner:** the project's creator controls everything, including who sees it, whether specific people or the entire organization.

Nadia is the Owner because she created the project. The twenty agents get Can view, which still lets them chat with Claude. The two seniors get Can edit, and Nadia should note that this also lets them manage other members.